"Remember to tell me the filename" is a sentence that the developer of a tailoring shop's order tracker planned to put in the agent's instructions, so that his linter tool would know what to check.

In Claude Managed Agents (beta header `managed-agents-2026-04-01`), that requirement belongs in the tool's definition. A `"type": "custom"` entry in `tools` on `POST /v1/agents` carries an `input_schema`, an object schema that describes the tool's input. For a tool named `run_linter`:

```json
"input_schema": {
  "type": "object",
  "properties": {
    "file_path": { "type": "string", "description": "Path to lint" }
  },
  "required": ["file_path"]
}
```

Two keys do the work. `properties` declares each input, here a single string called `file_path` with the description "Path to lint". `required` is a separate array of property names, placed beside `properties`, and listing `file_path` there marks it as mandatory. The schema sits in the tool entry next to `name`, `description` and `permission_policy`.